**Replacing the signing secret of an organization webhook endpoint**

The signing secret is the `whsec_`-prefixed value used to verify deliveries to an organization webhook endpoint (Claude API, beta). This Admin API request replaces it:

```
POST /v1/organizations/webhooks/{webhook_endpoint_id}/regenerate_signing_secret
```

The old secret stops working at once. Every delivery after that point is signed with the new secret, and this includes retries of events from before the change. Update your receiver right away.